**Extension Maintainer (MCP)**

An Extension Maintainer is a role that SEP-3392 (Extension Lifecycle, a Final Process SEP created 2026-09-25) defines for Model Context Protocol (MCP) extensions. The term means a maintainer of the extension's repository whose name is listed in that repository's `MAINTAINERS.md`. The Core Maintainers appoint the people in this role. They are normally the leads of the associated Working Group or the facilitators of the associated Interest Group. Every MCP extension MUST have at least one Extension Maintainer.